**Rolling an organization's Plugin back to an earlier version**

To serve members a different stored version of an organization-owned Plugin, such as an earlier one in a rollback, the Claude API has one call with a lasting side effect. The chosen version becomes pinned, meaning that versions uploaded through the API afterwards are kept in storage without replacing what is served. At present neither the API nor claude.ai provides a way to reverse the pin. The call is Update Plugin:

```
POST /v1/organizations/plugins/{plugin_id}
```